A snowplow-routing assistant runs where the city's identity provider mounts a signed token as a file. Its launcher script exports the path and several IDs before every start, and the developer would like them stored in one place.

A Workload Identity Federation profile does this. The Claude SDK reads the named configuration file and exchanges the JWT for a short-lived Anthropic token. In `<config_dir>/configs/production.json`, the `identity_token` object points at the mounted file:

```json
{
  "version": "1.0",
  "authentication": {
    "type": "oidc_federation",
    "federation_rule_id": "fdrl_...",
    "service_account_id": "svac_...",
    "identity_token": {
      "source": "file",
      "path": "/var/run/secrets/anthropic.com/token"
    }
  },
  "organization_id": "00000000-0000-0000-0000-000000000000",
  "workspace_id": "wrkspc_...",
  "base_url": "https://api.anthropic.com"
}
```

Should the token's location differ between hosts, leave `authentication.identity_token` out. The SDK then falls back to `ANTHROPIC_IDENTITY_TOKEN_FILE`, a path, or `ANTHROPIC_IDENTITY_TOKEN`, the literal JWT, from the environment.